A manufacturing firm's internal mail relay uses a certificate signed by the firm's own certificate authority. The engineer running self-hosted Claude Managed Agents on Docker Compose needs the server to trust it, since alert emails require STARTTLS with a trusted certificate.

She looks in `.env` first. If `SSL_CERT_FILE` is already set there, she adds the certificate to the file it names. Otherwise, she saves the certificate as `ca.pem` beside `docker-compose.yml` and makes it readable:

```bash
chmod go+r ca.pem
```

Next she uncomments the mount to `/etc/cma-server/ca.pem` in `docker-compose.yml` and adds this line to `.env`:

```text
SSL_CERT_FILE=/etc/cma-server/ca.pem
```

Either way, a restart comes last. She runs `docker compose up -d --force-recreate cma-server` from a terminal with no `ANTHROPIC_`, `CMA_`, `SSL_CERT_` or proxy variables set.